**I'm new to this! I'd love a link on our team page that opens Claude Desktop with a question already typed in. Is that possible, and will it send the message by itself?**

It's possible with the deep link `claude://claude.ai/new`, which opens a new chat in Claude Desktop on macOS, Windows, or Linux. Add the optional `q` parameter to fill the prompt field with your text:

```
claude://claude.ai/new?q=Summarize%20this%20week%27s%20release%20notes
```

The link prefills the text so that the person who clicked can review it and then send it. Sending remains their step. Leave `q` off and the link simply opens a new chat. The value of `q` must be URL-encoded, which is why spaces appear as `%20`, and it is truncated to roughly 14,000 characters.